Letting one Claude Managed Agents agent delegate to a researcher agent takes a list entry in the Anthropic Terraform provider, on the beta resource `anthropic_beta_agent`:

```hcl
multiagent = {
  multiagent_20261001 = {
    subagents = {
      enabled = {
        predefined_agents = [{
          agent = {
            id      = anthropic_beta_agent.researcher.id
            version = anthropic_beta_agent.researcher.version
          }
        }]
      }
    }
  }
}
```

Making the researcher available to a workflow uses the same structure under `workflows`. Delegation targets are therefore found at `subagents.enabled.predefined_agents`, and a workflow's usable agents at `workflows.enabled.predefined_agents`.